A meal-planning app builds a month of menus in the background. Claude has said "working on it" and finished its reply, and then the user types, "Make it vegetarian on Fridays." What should the app send?

Under async tools on the Claude API, the menu call has a running result and Claude has ended its turn, so the answer depends on whether output is ready. If none is, the user's message goes out as usual and the call stays running. If the menus are ready, their late result (a `tool_result` with the original `tool_use_id`) is placed ahead of the user's text in the same `user` message.

Claude Haiku 5.5 needs a different sequence. That model disregards a late result more often when the user's text shares the message. On Claude Haiku 5.5, send the ready result in its own request, wait for Claude's response, and send the user's text after it.